A blank line where a Deployment name should appear is a signal to pause during a Kubernetes upgrade of self-hosted Claude Managed Agents. Confirm which cluster `kubectl` targets, then repeat the lookup:

```bash
server=$(kubectl -n cma-server get deployment -l anthropic.com/role=server -o jsonpath='{.items[*].metadata.name}')
echo "$server"
```

With sandboxes already ended, the final shutdown step scales that Deployment to zero replicas and waits up to 90 seconds for the server pods to be deleted. It relies on the `$server` variable:

```bash
kubectl -n cma-server scale deployment/$server --replicas=0
kubectl -n cma-server wait --for=delete pod -l anthropic.com/role=server --timeout=90s
```